**When Claude Code proposes planning first**

An unclear approach became the only reason for Claude to suggest planning in Claude Code, as of version 2.1.345 (December 10, 2026). Where the right way forward was already plain, the suggestion stopped. That release also let Claude decide for itself whether the Explore agent and the Plan agent should be used. Both adjustments were made to the feature called plan mode.